The managing editor of a trade magazine wants to drop an outdated summary line from the setup that Claude uses in the newsroom's Slack channels. He worries that the edit might wipe the name or the guidance written for Claude.

Update Bundle in the Claude Tag beta organization API handles this. A Bundle is a set of grants and instructions that can be attached to Slack channels or workspaces, and the endpoint changes its name, description or instructions. The update is partial, which means any field left out stays unchanged. Sending null or an empty string clears `description` or `instructions`.

```
POST /v1/organizations/claude_tag/bundles/{bundle_id}

{"description": null}
```

This request clears only the description, and `""` would do the same. The name and instructions stay as they were. If the Bundle is one of those managed in claude.ai, the update returns 400.